**Q: I run `claude remote-control` at the top of my monorepo. When I start a session from claude.ai/code, am I stuck in that top folder?**

No. The Claude Code 2.1.339 release (December 7, 2026) added a Remote Control folder picker for new sessions at claude.ai/code. With it you can start a session in a subfolder of the folder that `claude remote-control` runs in, such as one package inside your monorepo. The picker requires Claude Code v2.1.334 or later, so run `claude --version` to check what you have installed.